# How guidance files shape Code Review for Claude Code

Code Review for Claude Code analyzes GitHub pull requests and posts its findings as inline comments. It is available on Team and Enterprise plans, but not to organizations with zero data retention enabled. By default it concentrates on correctness, meaning bugs that would break production. Two files in the repository widen or adjust that focus: `CLAUDE.md` and `REVIEW.md`. Both are additive, so their guidance sits on top of the default correctness checks.

## CLAUDE.md

When a pull request introduces a new violation of something stated in a `CLAUDE.md` file, Code Review reports it as a nit. A nit is the severity level for a minor issue that is worth fixing but is not blocking. The comparison also runs in the other direction. If the pull request changes code so that a statement in `CLAUDE.md` becomes outdated, Code Review flags that the docs need updating too.

A repository can hold several `CLAUDE.md` files, and Code Review reads them at every level of the directory hierarchy. Location determines scope: a rule written in a subdirectory's `CLAUDE.md` applies only to files under that path. A rule in `services/billing/CLAUDE.md`, for instance, governs files in `services/billing/` and has no bearing on files in `web/`.

## REVIEW.md

The second file holds rules that are specific to reviewing. It belongs in the repository root, where Code Review discovers it automatically. No configuration is needed: once `REVIEW.md` is in the root, it is found.